On his first morning at a bicycle-parts shop, a freelance engineer wants Anthropic's tooling for building store agents available in Claude Code before lunch. He needs the exact lines to run.

The commerce-builder plugin, which lives in the anthropics/commerce-agents GitHub repository, installs in two steps. The first adds the repository as a plugin marketplace, and the second installs the plugin from it:

```bash
claude plugin marketplace add anthropics/commerce-agents     # or the path of a local clone
claude plugin install commerce-builder@claude-commerce-agents
```

If he has already cloned commerce-agents, he can give the first command the path of that local clone in place of the repository name. One detail is easy to mistype: the install target is `commerce-builder@claude-commerce-agents`, with `claude-` in front, while the repository is named `anthropics/commerce-agents`. Once installed, the plugin gives him six skills and four commands for building shopping and merchant agents.